Contributors to a programming question-and-answer site are leaving, and their farewell posts share two complaints: similar answers get different rulings, and removals arrive with no reason attached.

Claude addresses each complaint when it is used for content moderation. Its advanced reasoning capabilities let it interpret complex moderation guidelines and apply them uniformly. That consistency helps ensure fair treatment of all content and reduces the risk of inconsistent or biased decisions, which can undermine user trust. Claude can also generate detailed and coherent justifications for its decisions, suitable for users or regulators who want a clear explanation, and this transparency supports trust and accountability. The site's developer puts the full guidelines into one moderation prompt that every post is judged against, and asks Claude to explain each decision to flag. The explanation can then be shown to the contributor whose answer was removed.